`add` is the SDK method name for AddResource, the Claude Managed Agents (beta) operation that attaches a `file` or `github_repository` resource to a session. It is not called `create`.

```
Python, TypeScript: client.beta.sessions.resources.add
Go:                 client.Beta.Sessions.Resources.Add
```

The method corresponds to `POST /v1/sessions/{session_id}/resources`. Self-hosted environments reject both of those resource types.